Dana runs a small wealth practice and keeps client portfolios in one system and client relationship records in another. When a question comes up, she switches between the two before she can answer it. She wonders whether Claude can reach both at once.

The Orion plugin, listed in the Claude marketplace by Orion Advisor Solutions, is made for this. It connects Claude to two Orion products: Orion Connect, which is Orion's portfolio accounting solution, and Redtail, which is Orion's CRM (customer relationship management system). Orion's stated purpose is that advisors can "move from question to answer without leaving the conversation." If Dana's firm uses Orion Connect and Redtail, she can select "Add to Claude" on the Orion listing and put her portfolio and relationship questions to Claude in one place.